**What `read_timeout_seconds` is doing in the worker**

*Reviewing a PR for our Python self-hosted worker. It passes a 60-second timeout to the MCP `ClientSession`. Needed, or noise?*

Keep it. When a Claude Managed Agents (beta) self-hosted sandbox worker wraps an MCP server as custom tools, a timeout on the MCP client gives a faster and clearer failure: a hung tool call becomes an error result instead of a stalled call. The setting belongs to the MCP session the worker opens at startup:

```python
async with (
    streamable_http_client(MCP_SERVER_URL) as (read, write, _),
    ClientSession(
        read, write, read_timeout_seconds=timedelta(seconds=60)
    ) as mcp_session,
):
    await mcp_session.initialize()
```

The name `streamable_http_client` requires `mcp` 1.24 or later.